A data journalist named Rosa types a city name after her Claude Code shortcut, but the name never turns up in the prompt where she expected it.

Claude Code slash commands take dynamic arguments through placeholders such as `$ARGUMENTS`, `$1` and `$2`. When arguments are not substituting, the testing guide in the plugin-dev plugin's command-development skill (anthropics/claude-plugins-official) says to verify the placeholder syntax in the command file:

```bash
grep '\$1' .claude/commands/my-command.md
grep '\$ARGUMENTS' .claude/commands/my-command.md
```

These searches show whether the placeholders are written in the file and on which lines of text. The guide also suggests testing with a simple command first:

```bash
echo "Test: \$1 and \$2" > .claude/commands/test-args.md
```

That line creates a minimal command file, `test-args.md`, holding only a short phrase and two positional placeholders. Rosa can try substitution there, apart from everything else in her real command.